# Decision guide: which part of openshell-policy decides what

The openshell-policy reference in anthropics/claude-quickstarts holds Claude Managed Agents sessions to network policies in NVIDIA OpenShell sandboxes. A profile there is a kind of agent. Different questions go to different components.

**May this session run at all?** `dispatcher/hook.sh` answers. It takes the profile from the operator's environment map and the agent's id and version from the session, read with the session's own token. A session covered by a stop is refused, as is an agent the profile does not admit. The script `../openshell/on-work.sh` carries out the sandbox lifecycle and token handoff, with one run per session at a time.

**Should a pending proposal for more access be granted?** That falls to `agentpolicy grow`, the reviewer service on the sandbox host. For an optional judgement step it uses a reviewer agent, which is a workerless Managed Agents session whose single custom tool is `decide`.

**Should the profile's starting grants change?** The operator runs `agentpolicy promote` or `agentpolicy shrink` by hand. Each prints a proved change as a diff, and adding `--apply` writes it.

**Must something halt now?** The operator uses the kill switch, `agentpolicy stop`, on demand, paired with `agentpolicy resume`. The reviewer's circuit breaker takes the same path.

**Which of these need the operator's API credential?** That credential, from `ant auth login` or `ANTHROPIC_API_KEY`, can create agents and sessions, run reviewer sessions, interrupt sessions and free refused sessions' work items. `stop` and `resume` hold it. The reviewer service holds it in `claude` mode, and so that its breaker can interrupt sessions. `ant apply` and the demo hold it too. The sandbox host's dispatcher never receives it, and neither does any sandbox.